**A few of our engineers are happy to share their Claude Code sessions with Anthropic. Can we turn on the Development Partner Program just for them and leave everyone else out?**

The program doesn't work per person. The Development Partner Program, Anthropic's optional way for eligible organizations to share Claude Code sessions for service improvement and model training, is an organization-wide setting. Once the organization enrolls, it applies to all members, not only to the volunteers.

Enrollment also isn't silent. Every member of the organization will be informed that the organization has joined the program. Treat it as one decision made for the whole organization.